The `anthropic-beta: ce-plugins-2026-09-01` header is optional on Validate Plugin Marketplace Archive, the Claude Plugins API endpoint that tests a zipped plugin marketplace for Claude Enterprise organizations without HIPAA readiness enabled. The endpoint accepts the header but does not require it. A request that leaves it out must send `anthropic-version`, as this call does:

```bash
curl https://api.anthropic.com/v1/organizations/plugin_marketplaces/validate_archive \
    -H 'Content-Type: multipart/form-data' \
    -H 'anthropic-version: 2026-10-21' \
    -H "Authorization: Bearer $ANTHROPIC_API_KEY" \
    -F 'archive=@/path/to/archive'
```